**Too many tool definitions riding along**

Two developers compare notes. Yuki's operations agent connects to many internal systems, and its tool definitions fill tens of thousands of tokens per Claude API request. Bram's agent has eight tiny tools.

Tool search with `defer_loading` is for Yuki. It adds a search step so that tool schemas can be deferred, which reduces cost when schemas are many or heavy. Bram should leave it off: under roughly 10K schema tokens the search step is just overhead.

The August 2026 Claude Cookbook cost-optimization guide measured Bram's situation. Its agent's schemas totaled a few hundred tokens, and adding tool search deferral to Sonnet at medium effort raised cost from about $0.050 to about $0.054 per task. Deferral also trades added latency for lower cost. Each developer should total up schema tokens before deciding.